Grace, an administrator at a publishing house, used to open the page where allowed addresses are managed from her home connection. She wants to trace when the rule governing access to that page was changed.

The Compliance API tracks this setting. On an `org_ip_restriction_updated` activity from `GET /v1/compliance/activities`, the optional boolean `ip_allowlist_console_enforced` reports the state after the change. True means the organization's IP allowlist also applies to its IP allowlist settings page. False means people who can change the allowlist may open that page from any address.

```
GET /v1/compliance/activities?activity_types[]=org_ip_restriction_updated
```

Grace should look for activities where the field is present. It is absent when the change was not to this setting, and also for activities recorded before the field was added.